Someone waiting on a data-cleanup agent wants to know which step it has reached. To get that visibility, search the prompt for wording that discourages reporting, for example a rule to stay quiet until finished, and delete it. Then state plainly that the user should receive progress updates. Both steps are recommended for Claude Fable 5.1, which tends to write few such updates over long turns of tool calls. Its prompting guide treats the topic under "Ask for user-facing progress updates."